Whether Claude asks a plant how it costs scrap depends on the ERP. With Infor M3 it has to ask, because M3 supplies no standard cost to the Claude for Manufacturing plugin, and it also asks when NetSuite is not connected. In those cases the answer is an ordinary, non-sensitive config value, noted along with where it came from. A live NetSuite connector removes the question, since it is authoritative on the method in use, and "standard cost from NetSuite" describes a method rather than a rate. The `onboarding` skill calls this item the scrap costing basis and keeps it apart from commercial rates.